**Q: I noticed the RTMS skill in the Zoom plugin has a RUNBOOK.md. Every agent skill has to ship one of those, right?**

No. The RTMS 5-Minute Preflight Runbook, part of the partner-built Zoom plugin in anthropics/knowledge-work-plugins, addresses this directly in a note about skill docs. It says the standard entrypoint for an agent skill is `SKILL.md`, and that `SKILL.md` also serves as a navigation convention when a skill's documentation is larger. The runbook file itself has a different status: it is an operational convention that is recommended, and it is not a required skill file. So `RUNBOOK.md` is there as a practical preflight checklist for RTMS problems, while `SKILL.md` is the file the agent-skill standard treats as the way in.